**Can I reuse my Admin API key for the Compliance API directory?**

*I already have an `sk-ant-admin01-...` key. Surely an admin key can list organizations and users?*

No. The Claude Compliance API directory and effective-settings endpoints reject Admin API keys: any call authenticated with an `sk-ant-admin01-...` key returns 403 Forbidden. The only key type they accept is a Compliance Access Key, which has the form `sk-ant-api01-...`. You create one in claude.ai, or at admin.claude.com if your parent organization is enrolled in Centralized Management. Send it in the `x-api-key` header:

```bash
curl --fail-with-body -sS \
  "https://api.anthropic.com/v1/compliance/organizations" \
  -H "x-api-key: $ANTHROPIC_COMPLIANCE_ACCESS_KEY" \
  -H "anthropic-version: 2026-10-21"
```